Claude's inline visuals, the diagrams, charts and tools that Claude draws within a chat answer, need no special setup. Claude decides when a visual would help. A user can also request one directly with any version of "draw this," "show me," "can I see that," or "visualize this." The same phrases bring one in when a visual was expected and did not appear. The feature works on claude.ai on the web and in the desktop apps, on all plans while in beta, and not yet on mobile.